New user input during a wait is handled in one of two ways with async tools on the Claude Messages API. The situation is that Claude has ended its turn while a call answered with `status: "running"` remains open. With no result ready, the application sends the user's message as usual and the call keeps running. With a result ready, the `tool_result` block goes ahead of the user's text in the same message. Claude Haiku 5.5 is the exception: there the result gets a request of its own.